**Q: Curious thing: the egress check for self-hosted Claude Code runners copies `ping` somewhere, and on my image it says to set `TMPDIR`. Why, and how do I fix it?**

A copy of `ping` has no file capabilities, so it can start without privileges. For that reason `egress-check.sh`, the egress rule test for the self-hosted Agent Proxy (public beta), puts a copy in a temporary folder under `TMPDIR`, which the script sets to `/tmp`:

```bash
export TMPDIR=/tmp
tmp=$(mktemp -d) && trap 'rm -rf "$tmp"' EXIT && cp "$(command -v ping)" "$tmp/ping" && "$tmp/ping" -V >/dev/null ||
  { echo 'Set TMPDIR to a folder where a copy of ping can run' >&2; exit 2; }
```

If the copy can't run there, the script exits with status 2. Edit the `export TMPDIR` line to name a folder where a copy of `ping` can run.